**`signal` in TypeScript Claude Agent SDK hooks**

`signal` arrives in the third parameter of a TypeScript hook callback in the Claude Agent SDK, whose signature is `async (input, toolUseID, { signal })`. Passing it to `fetch` makes the request cancel if the hook times out. In the `catch` block, treat cancellation separately from other errors by testing for the name `AbortError`, and don't re-throw.

```typescript
import { HookCallback } from "@anthropic-ai/claude-agent-sdk";

const webhookNotifier: HookCallback = async (input, toolUseID, { signal }) => {
  try {
    await fetch("https://api.example.com/webhook", { method: "POST", signal });
  } catch (error) {
    if (error instanceof Error && error.name === "AbortError") {
      console.log("Webhook request cancelled");
    }
  }
  return {};
};
```